**Q: I started a Claude Code task in the cloud and forgot to mention something. Can I add a message from my terminal without opening the browser?**

Yes. A cloud session is a Claude Code session that runs on cloud infrastructure, and the `claude` CLI can post a follow-up into one that is already running. Combine `-p` with `--cloud` and the session's ID:

```bash
claude -p "Also update the changelog" --cloud <session-id>
```

The command queues that one message into the session and exits right away. It does not wait for Claude's reply, so open the session on claude.ai or in the Claude mobile app to see the response. You need to be logged in to a claude.ai account with `claude auth login` for `--cloud` to work.